# When Claude Code asks a gateway for its model list

Gateway model discovery is a Claude Code feature that queries an LLM gateway at startup and adds the returned models to the picker, the interactive list that the `/model` command opens. It is off by default, and a developer or administrator turns it on with `CLAUDE_CODE_ENABLE_GATEWAY_MODEL_DISCOVERY=1`.

The feature covers one API format, Anthropic Messages, which is the format selected by `ANTHROPIC_BASE_URL`. Two conditions prevent it from running. The first is any provider variable of the form `CLAUDE_CODE_USE_*`, such as `CLAUDE_CODE_USE_BEDROCK=1`, and setting `ANTHROPIC_BASE_URL` alongside that variable doesn't bring discovery back. The second is an `ANTHROPIC_BASE_URL` that is missing or that points at `api.anthropic.com`. Turning off nonessential traffic is not one of these conditions: the gateway is the only recipient of the request, so Claude Code still sends it.

The call itself is:

```
GET /v1/models?limit=1000
```

By default Claude Code waits 3 seconds. If the gateway takes longer, discovery fails and nothing is reported to the developer. On Claude Code v2.1.269 or later, `CLAUDE_CODE_GATEWAY_MODEL_DISCOVERY_TIMEOUT_MS` extends the wait.

Results are written to a cache file that each startup refreshes. The path is `~/.claude/cache/gateway-models.json`, and on Windows it is `%USERPROFILE%\.claude\cache\gateway-models.json`. Setting `CLAUDE_CONFIG_DIR` moves the cache under that directory. When the request fails, or the gateway has no `/v1/models` endpoint, the picker shows either the list cached at the previous startup or the built-in model list.